**Will `max_digits` and `decimal_places` keep my prices tidy?**
*They showed up as raw keywords in the schema I send to Claude structured outputs from Python, and nothing complained.*

They won't. In structured outputs, where Claude's response follows a JSON Schema you supply, Pydantic's `max_digits`, `decimal_places`, `multiple_of`, `ge`, `gt`, `le` and `lt` are position-dependent, and so is `example`. Placed on an object, or next to `anyOf` or `$ref`, any of them triggers a 400 error. Anywhere else the Claude API accepts the keyword and doesn't enforce it.

```json
{ "type": "number", "decimal_places": 2 }
```

That field passes, but the two-place limit has no effect on the output, so validate the value in your own code. Claude 5.5 and earlier models differ in some rules and limits.